A school timetabling tool, written in Java, has a small home-made class that reads a text file for the Claude key and the server address and then hands both to the client. The maintainer would like to delete it.

The Anthropic Java SDK already accepts these settings in three forms: a builder method in code, a Java system property, or an environment variable.

- The API key is `apiKey()`, `anthropic.apiKey` or `ANTHROPIC_API_KEY`. It has no default.
- The access token is `authToken()`, `anthropic.authToken` or `ANTHROPIC_AUTH_TOKEN`. It also has no default.
- The address of the API is `baseUrl()`, `anthropic.baseUrl` or `ANTHROPIC_BASE_URL`, and it defaults to `"https://api.anthropic.com"`.

After exporting `ANTHROPIC_API_KEY`, the tool needs one line, and the address can stay unset:

```java
AnthropicClient client = AnthropicOkHttpClient.fromEnv();
```

Where a system property and its environment variable are both set, the property wins.